Suppose a case score drops in the third round of an eval hillclimb on a Claude app and a developer wants to see why. On a custom results page (one made in addition to `report.html`), the cell holding that score links to its trace file, provided one exists. The round itself shows its diff and the opening line of its `change.md`. Both follow from one rule for such pages: every number leads to its evidence, by link.